**Q: Are there any limits on which GitHub repositories I can add to a Claude Tag Bundle through the API?**

There is an availability condition on new entries. Update Bundle Repositories (`POST /v1/organizations/claude_tag/bundles/{bundle_id}/repositories`), a beta organization endpoint in the Claude API, replaces the lists of GitHub repositories that a Bundle grants Claude write access or read-only access to. Any entry you send that the list does not already hold must be available to the organization. The requirement is stated for additions to a list, whether the write-access list or the read-only list, so confirm that a repository is available to your organization before you add it.